**Q: I'm writing my first MCP server and it needs a language model to draft some text. Can the server ask the connected client to run the model call for it?**

Yes. The Model Context Protocol calls this sampling. In specification version 2026-07-28, the server sends the client a `CreateMessageRequest`, which asks the client to sample an LLM on the server's behalf. The request travels from server to client. Its `method` is `"sampling/createMessage"`, and it must include a `params` object of type `CreateMessageRequestParams`:

```ts
interface CreateMessageRequest {
  method: "sampling/createMessage";
  params: CreateMessageRequestParams;
}
```

Before you build on it, know that sampling is deprecated as of protocol version 2026-07-28 (SEP-2577). It stays in the specification for at least twelve months.